**Reusing an existing lead as someone else's delegate**

An engineering lead agent already coordinates a reviewer and a test writer, and a developer tries to list it under a new project-wide agent. The Claude Managed Agents beta refuses with a 400 validation error, on create and on update, because delegation stops after one level. Moving the reference from `subagents.predefined_agents` to `workflows.predefined_agents` doesn't help, as the rule governs both. What disqualifies the engineering lead is having `multiagent` set in its definition. Note that Amazon Bedrock supports only the `coordinator` type, not `multiagent_20261001`.